Some turns in the TypeScript Agent SDK are completed by a command, such as `/compact`, and never enter the agent loop. From Agent SDK v0.3.268, the success result of such a turn reports the command's name, always without its arguments. Turns that did enter the loop report nothing here, and neither do sends that ran no command. On `SDKResultMessage`, the name appears in `local_command`.

```typescript
import { query } from "@anthropic-ai/claude-agent-sdk";

for await (const message of query({ prompt: "/compact" })) {
  if (message.type === "result" && message.subtype === "success") {
    console.log(message.local_command);
  }
}
```